# Code review: proxy variables in a macOS `managed-settings.json`

**Change under review:** an administrator connecting Claude Code to Claude for Government (early access) adds three lines to the `env` block of `/Library/Application Support/ClaudeCode/managed-settings.json`. The `env` block is the part of Claude Code's managed settings that holds environment variables. This excerpt omits the block's other, required variables.

```json
{
  "env": {
    "HTTPS_PROXY": "",
    "HTTP_PROXY": "",
    "NO_PROXY": ""
  }
}
```

**Comment 1: empty strings are not neutral.** An empty value switches off a proxy that a user would otherwise use. If these Macs connect directly, delete all three lines.

**Comment 2: if you manage a proxy, fill in six names.** Each variable goes in under both its uppercase and its lowercase name, and the bypass list keeps `localhost`, `127.0.0.1`, and `::1`.

```json
{
  "env": {
    "HTTPS_PROXY": "http://proxy.example.corp:8080",
    "https_proxy": "http://proxy.example.corp:8080",
    "HTTP_PROXY": "http://proxy.example.corp:8080",
    "http_proxy": "http://proxy.example.corp:8080",
    "NO_PROXY": "<your bypass list>",
    "no_proxy": "<your bypass list>"
  }
}
```

Once this ships, Claude Code uses that proxy wherever the device connects from, and it takes the place of any other proxy setting on the Mac.

**Comment 3: Claude Desktop is in scope.** Chat, Cowork, and Code in Claude Desktop run through Claude Desktop's own Claude Code, which reads these managed settings. It picks up the proxy values, along with `requiredMaximumVersion` if you set one.

**Comment 4: the profile route.** You can deploy a configuration profile instead of the file. It sets the same top-level keys in the `com.anthropic.claudecode` managed preferences domain, and `env` becomes a dictionary of strings. Choose the file or the profile for each device.